An operations assistant at an advisory firm keeps receiving scanned statements that arrive sideways. The same few lines of code to turn pages get written again each time, and she wants a result that comes out the same on every run.

The skill-creator skill in Anthropic's financial-services repository recommends a skill's `scripts/` folder, which holds executable code such as Python or Bash. Its rule is to include code there when the same code is being rewritten repeatedly or deterministic reliability is needed, and its own example is `scripts/rotate_pdf.py` for PDF rotation tasks. The listed benefits are that scripts are token efficient, deterministic, and may be executed without loading into context. The guide adds one caveat: Claude may still need to read a script for patching or for environment-specific adjustments.